Telling one kind of API error from another in Go code became a method call on 2026-04-23, when API errors in `anthropic-sdk-go` gained `Type()`. Structured outputs with auto-parse, supplied through `Schema any`, arrived on that date too. Both improvements were part of release 1.38.0 of the Anthropic Go SDK.